**Letting the user speak while a slow job runs**

A user may write while an application using async tools on the Claude Messages API is delaying its reply to the wait tool. The delay ends then. One `user` message carries the wait's answer and any late results, followed by the user's words at the end. For work still in progress, Anthropic's recommended addition is the instruction below, appended after a space to the `content` of the `wait` answer.

```text
If a message from the user follows that you have not answered and it needs a tool call, make that call now. Otherwise write your reply in a response with no call, even if you can only say that the work is still running. Do not call wait in that response.
```